An authorization endpoint, for example `https://sso.example.corp/authorize`, is called by the member's browser during OAuth sign-in. For that reason, the device that tests sign-in to an MCP server behind a Claude Enterprise MCP tunnel must be able to reach it. The endpoint has to be public or on a corporate network that the device is on. The tunnel cannot carry this call, because a tunnel hostname accepts connections only from Claude and a browser can't load it.